At a fintech startup, Aisha oversees forty repositories that range from a marketing site to the payments service. Claude reviews the pull requests on all of them, and she wishes that she could treat the payments service differently from the rest without maintaining a separate process for it.

Code Review gained review levels in the Claude Code 2.1.304 release of October 19, 2026. There are three: Quick, Standard and Deep, with Standard as the default. Owners choose the level for the organization, and they can give individual repositories a level of their own. As an Owner, Aisha could leave the organization on Standard, set the payments repository to Deep, and set the marketing site to Quick. A team lead who is not an Owner would need to ask one, because the choice of level belongs to Owners.